An irrigation planner for farms answers Claude's call to a slow soil-moisture model with the words "still working". Later the developer realizes the call already counted as finished, even though the text said otherwise.

With async tools on the Claude Messages API, the `status` field decides. A running result is a `tool_result` block with `status: "running"`, and it leaves the call open. A final result is any other `tool_result` block, including one with no `status` field, and it ends the call.

```json
{ "type": "tool_result", "tool_use_id": "toolu_01", "content": "Still working." }
```

That block is final. This one is running:

```json
{ "type": "tool_result", "tool_use_id": "toolu_01", "content": "Still working.", "status": "running" }
```

The planner sends the running form first and the outcome later under the same ID, with `{ "type": "wait_20261101", "name": "wait" }` declared in `tools`. Running results work for custom tools on Claude Opus 4.8 and newer, such as `claude-opus-5-6`; older models return a 400 error.